**Mod approvals in auto, plan and `dontAsk` modes**

An installed mod's `tool.check` approval has a different effect in three Claude Code permission modes when the setup lacks managed settings, a `managed-mcp.json` file, and a Team or Enterprise `/login` as the session's credential:

- **Auto mode**, where a classifier reviews actions instead of you: a call the mod approves can run without a classifier check.
- **Plan mode**: the mod can't approve a call that isn't read-only, such as a file edit or a shell command that writes.
- **`dontAsk` mode**: the mod can approve a call that nothing but the mode would deny.